**Effort level names across models**

Effort level names such as `medium` and `high` do not correspond to the same amount of thinking from one Claude model to another. Effort is the setting that trades off intelligence, latency and cost, and an effort sweep means testing each level against your own evals. Because the labels are not comparable across models, a sweep completed on Claude Fable 5 should be run again on Claude Fable 5.1.